`allowedWorkspaceFolders` makes Claude Desktop keep Claude's file tools in a Code session inside the allowed roots, meaning the folders the key lists. There are narrow exceptions. The tools can read plugin files outside the roots, and in a local session they can read Claude Code's own plan files. In **Plan** mode, they can write to those plan files as well.